On Windows, Claude's workspace in Claude Desktop depends on how device policy treats the `NT VIRTUAL MACHINE\Virtual Machines` group. A Group Policy or MDM policy blocks the workspace if it places that group under **Deny log on as a service**. Assigning the **Log on as a service** right while leaving the group out has the same effect. Administrators deploying the app for Claude for Government will recognize either condition by the message **A Windows security policy is blocking Claude's workspace**.